**Q: Slack Org Admin here. Removing the org-wide Claude app install from our Enterprise Grid deletes the Claude data, right?**

No, not on its own. Removing an org-wide installation of the Claude app doesn't delete data, whether you remove it from the entire grid or from just one of its workspaces. The deletion step happens on the Claude side: ask an Owner of the Claude organization to disconnect the Grid in that organization's Claude Tag settings.